**`inference.foundry.resource`**

`inference.foundry.resource` holds the name of the Microsoft Foundry resource that a self-hosted Claude Managed Agents server sends model calls to. It goes in the server's settings file together with `inference.provider: foundry`. The name is the first part of the resource's hostname, which has the form `<resource>.services.ai.azure.com`.

```yaml
inference:
  provider: foundry
  foundry:
    resource: my-resource
```